`sessions.resources.add` and `StreamEvents` are two irregular method names in the Managed Agents (beta) SDKs. The first adds a resource to a session, using `add` where other resources use `create`. The second is Go's method for streaming events; it is not called `Stream`, even though Python and TypeScript name theirs `stream`.

```
Python / TypeScript: client.beta.sessions.resources.add
Go:                  client.Beta.Sessions.Resources.Add
Python / TypeScript: client.beta.sessions.events.stream
Go:                  client.Beta.Sessions.Events.StreamEvents
```